A Claude Code setup that goes through an LLM gateway or proxy, and authenticates by API key, `apiKeyHelper`, or custom headers, could be told `Not signed in to the Cloud gateway — run /login.` even though no administrator had required a gateway sign-in. Nothing in the configuration needs editing in that situation; moving to v2.1.266 or newer is the whole fix. The false message came from a regression in Claude Code v2.1.265 that hit some of these configurations.